**`created_at` and `accessed_at` follow different digit rules**

`created_at` and `accessed_at` are both RFC 3339 UTC strings with a `Z` suffix, yet they format fractions differently. Code that regenerates them for a leaf (event entry) of the Access Transparency transparency log (beta, Claude Compliance API) has to reproduce the served text exactly.

| Fraction | `created_at` | `accessed_at` |
| --- | --- | --- |
| Zero | no digits | no digits |
| A quarter second | `.250000` | `.250` |

`created_at` uses six digits whenever its microseconds are nonzero. `accessed_at` uses 0, 3, 6, or 9 digits, choosing the shortest that keeps its nanoseconds exact.